Customer incident triage at Deepgram, with Claude, now returns verified root causes in minutes, where it once took a multi-day back-and-forth. Under the earlier process, an engineer pulled logs and metrics by hand, pieced them together and wrote a response. The data lived in five places, and the engineer who fielded a report was not always the one who owned the affected service. Anthropic's case study on Deepgram reports the change.